# How to move an existing organization webhook endpoint under your encryption key

This procedure applies to organization webhooks (beta, Claude API) when your default workspace uses a customer-managed encryption key, which is a key you hold in your own key management service, and an endpoint was created before that key took effect. An endpoint is a URL registered through the Admin API to receive events about your organization.

Such an endpoint is not converted when the key takes effect. Each of its values stays under Anthropic's key until a request encrypts it with yours. You also can't inspect the result, because no field reports which key protects a value, so keep your own record of the endpoints you have processed.

1. Send an update with `POST /v1/organizations/webhooks/{webhook_endpoint_id}`. Any update causes `name` and `description` to be encrypted with your key.
2. Replace the secret with `POST /v1/organizations/webhooks/{webhook_endpoint_id}/regenerate_signing_secret`. This encrypts the signing secret, which an update does not do.
3. Put the new secret into your receiver immediately. The old one stops working at once, and retries of earlier events are signed with the new one.

Endpoints created after the key takes effect need none of this, since the create request encrypts the name, description, and secret.

Three errors are worth knowing for this job. A `404` can mean the request lacked the `anthropic-beta: webhooks-2026-10-07` header, or that the `webhook_endpoint_id` matches no endpoint in your organization. A `403` means the account's role lacks a permission, and the error names it; with an `org:admin` token, a personal key, or a service account key, both steps require the `admin` role. A `409` can mean another request was changing your organization's endpoints at the same moment, in which case you retry.